A company can be a provider for one AI system and a deployer for a different one, so one label for the whole business would not describe its position under the EU AI Act. That is the account given by the cold-start-interview skill in Anthropic's ai-governance-legal plugin. It treats both risk tier and role as per-system assessments when the EU is in the user's jurisdiction footprint, with importer, distributor, authorized representative and product manufacturer as the other possible roles. For that reason the skill builds an inventory of systems.